The Owner and Primary Owner roles are the ones that can cancel a Claude Team plan subscription. Anyone else in the organization lacks that ability, so a member who wants the subscription ended has to take the request to someone holding one of those two roles. The cancellation itself is done under Organization settings > Billing, and it stops the charge for the next billing cycle.